Beatriz is a wealth adviser who has never opened a terminal. A colleague told her about ready-made finance agents, and she wants to add one using menus alone.

Claude Cowork lets her install Claude for Financial Services plugins from its settings. She opens **Settings → Plugins → Add plugin** and then has two choices.

The first is to paste the repository URL, `https://github.com/anthropics/financial-services`, and pick the agents and verticals she wants from the marketplace list. Agents run a named workflow end to end, and verticals are bundles of skills, slash commands and data connectors.

The second is to upload a zip. Any directory under `plugins/` can be zipped and dropped in, for example `plugins/agent-plugins/pitch-agent/`. If her colleague has already zipped one such directory, Beatriz can drop that file into the same Add plugin dialog.